**Q: What do I have to set for live eval runs of the support-desk example in single-agent-loop-kit, and does it matter where I launch Claude Code?**

Two variables are needed, one for the credential and one for the model:

```bash
export ANTHROPIC_API_KEY=<your key>
export KIT_MODEL=<the Claude model id you use>
```

The support-desk runbook in anthropics/single-agent-loop-kit adds that any credential the Anthropic SDK can find works in place of the key.

Where you launch Claude Code does matter. Start it with `claude` from the same terminal in which you activated the virtual environment holding the SDK and exported the variables. That way the eval runs that Claude Code launches see the virtual environment and both variables.